A notice about a failed connector does not mean that the whole search stopped, because Claude still goes through the other tools that are connected. The first remedy is to open Settings > Connectors and reconnect the affected tool. If that doesn't solve the problem, the next step is to contact an Owner of the organization. This is how connector failures are handled in enterprise search, Claude's "Ask Your Org" project for Team and Enterprise plans.